**`auth.mcp_oauth.refresh.token_endpoint_auth`**

`token_endpoint_auth` sits inside the refresh token configuration, `auth.mcp_oauth.refresh`, of the `anthropic_beta_vault_credential` data source, which reads a credential stored in a vault through the Anthropic Terraform provider (public beta). It has three nested read-only attributes: `client_secret_basic`, `client_secret_post` and `none`. Each of the three has no fields of its own.

```
auth.mcp_oauth.refresh.token_endpoint_auth
  client_secret_basic (Attributes)
  client_secret_post  (Attributes)
  none                (Attributes)
```